While reading server logs for a university library's catalogue, Samuel notices a crawler making requests and wants to know whether it really comes from Anthropic before deciding what to do about it.

Anthropic provides a list of IP addresses for this check. If a crawler's source IP address is on that list, it indicates that the crawler is coming from Anthropic, which operates three web robots: ClaudeBot, Claude-User and Claude-SearchBot. Samuel takes the source address from his logs and compares it with the list.

He should not turn the list into a blocklist if his goal is to opt out. Blocking those addresses may not work correctly or persistently guarantee an opt-out, since it impedes Anthropic's ability to read robots.txt. Opting out requires a robots.txt rule, such as `User-agent: ClaudeBot` followed by `Disallow: /`.